Optimizing prompts for specific node types, nodes being the building blocks of an n8n workflow, was the ongoing work that n8n's JP van Oosten credited for one internal success. A complex workflow for tracking engineering progress needed several form nodes, and they were used correctly on the first try. The tool that assembled it was n8n's AI Workflow Builder, whose prompts were tailored to Claude Sonnet 4.5 according to a Claude customer case study.